**Q: After some back and forth, Claude Cowork finally does our headcount reconciliation the way I like. Can I keep that setup instead of rebuilding it?**

Save it as a skill of your own. First tell Claude your rules for the task, such as your break categories (the types of differences you track) and your loaded-cost assumptions. A few minutes of conversation covers it. Then send:

```
Make what we've done in this task so far into a skill called /headcount-recon.
```

Review the skill Claude produces, and save it if Claude hasn't already done so. From then on, `/headcount-recon` runs the reconciliation with your standards.